**Is there anything in the Claude marketplace for GIS work, like maps and spatial data?**

Yes. GIS Cloud is listed in the Claude marketplace as a plugin for running an entire GIS (geographic information system) workflow in plain language. The listing's tagline reads: "Run your entire GIS workflow in plain language: maps, data, analysis, field apps, and reports." That scope means the plugin is not limited to drawing maps. It also covers the underlying data, the analysis performed on that data, apps for people working in the field, and the reports produced at the end. The listing includes an "Add to Claude" link for connecting it.